**How the canva-creator skill stages social posts in HubSpot**

These steps describe Stage 5 of canva-creator, a campaign skill in Anthropic's small-business plugin. Social staging requires HubSpot Marketing Hub Professional; on Starter or Free, the skill skips this stage and exports a CSV instead.

**1. Create the campaign.** Send the campaign name and the start and end dates from the posting calendar:

```
POST /marketing/v3/campaigns
```

**2. Stage each post.** For every calendar row whose path is `Canva (social)`, send a `POST` to the HubSpot Social API with these fields:

- `channel`: the calendar channel mapped to a HubSpot account ID.
- `scheduledAt`: an ISO 8601 datetime, confirmed to be in the future before the call is made.
- `content.body`: the caption the owner approved.
- `attachments`: the permanent Canva export PNG URL from Stage 3.
- `status`: `SCHEDULED`.

The status is never `PUBLISHED`. The skill does not publish anything, so go-live stays with the owner, who can cancel or edit any post in HubSpot.

The attachment comes from an earlier rule. During design generation the skill always exports a design to a permanent PNG before presenting it, because a Canva job can succeed without the design rendering correctly. The `design.canva.ai` URLs that Canva's autofill returns expire, so the skill never embeds them in messages.

**3. Confirm the queue.** Fetch the scheduled posts:

```
GET /marketing/v3/social/posts?status=SCHEDULED
```

Show the owner the resulting list along with a direct link to the HubSpot campaign view.